**The object behind an action button**

When the chat agent in the Claude Agent SDK email-agent demo supplies parameters to an action template, the result is an object with its own `instanceId`, a `templateId`, agent-written button text in `label`, the handler's `params`, a `sessionId` and a `createdAt` timestamp. It may also carry a `description` and a button `style` of `"primary"`, `"secondary"` or `"danger"`. The TypeScript type of this object is `ActionInstance`.

```typescript
{
  instanceId: "act_abc123",
  templateId: "send_payment_reminder_acme",
  label: "Send payment reminder to ACME Corp for Invoice #2024-001",
  params: { invoiceNumber: "INV-2024-001", daysPastDue: 15 },
  style: "primary",
  sessionId: "session_xyz",
  createdAt: "2025-01-06T10:30:00Z"
}
```